A department head's AI idea has been rejected, and she asks the company's AI governance counsel two things: exactly why, and whether a smaller version could pass.

For a NOT APPROVED result, the use-case-triage skill in the ai-governance-legal plugin (anthropics/claude-for-legal) has Claude state a Reason: the specific red line (a use the team treats as an automatic no), policy prohibition or use case registry entry that applies.

A second field, "If there's a version of this that could work," is optional. The skill's sample wording is: "A narrower version that keeps a human in the loop for every adverse decision might clear the elevated tier. That would require..." Elevated is one of the governance tiers, alongside Standard and High. Claude is told to include this field only if it is genuinely true: "Don't offer a workaround for every no." Her result may therefore carry a reason and no alternative.